**What are the entry points for subsessions, broadcasting and live transcription in the Windows Zoom Video SDK?**

All three are reached from the root `IZoomVideoSDK` object, each through a different accessor. To join a subsession, get the subsession helper and call `joinSubSession(id)`. To start a broadcast, get the broadcast streaming controller and call `startBroadcast()`; this accessor's name ends in `Controller` rather than `Helper`. To begin live transcription, get the live transcription helper and call `startLiveTranscription()`. The feature table in the Zoom plugin's singleton hierarchy guide gives the full paths:

```cpp
sdk->getSubSessionHelper()->joinSubSession(id);
sdk->getBroadcastStreamingController()->startBroadcast();
sdk->getLiveTranscriptionHelper()->startLiveTranscription();
```